**The connector's service account as Claude Tag's audit trail**

The service account that an admin creates for a connector is the identity under which Claude Tag's actions appear in every connected service other than Slack and code, whenever Claude acts as itself. It is the general-purpose audit trail. Because the organization provisioned the credential, the connected service's own audit log shows Claude's actions under an account the security team already monitors. Tasks that use a member's personal connectors are recorded under that member's name instead.